`opened_at` and `closed_at` are the two timestamp fields in the maintenance export spec of Anthropic's Claude for Manufacturing plugin. Both must be written in ISO 8601 with an offset, as in this example:

```
2026-09-08T06:12:00-04:00
```

The spec gives the reason that naive timestamps, which carry no offset, break cross-system correlation. `opened_at` is always required. `closed_at` is required once the work order is closed, and while the work order is open it stays blank, never zero.